Before launch, the developer of a chemistry homework helper searches for a switch that controls the checks behind declined requests. The product calls the Messages API for quick answers and uses Managed Agents for longer tasks.

Those checks are safety classifiers, and their declines are classifier refusals. For supported models they are always on in both the Messages API and Managed Agents, so the work lies in handling them. On the Claude API, their status is available for the Messages API and beta for Managed Agents. Detection differs between the two. A Messages API refusal is an HTTP 200 response with `stop_reason` set to `refusal`. In Managed Agents, a refusal ends the agent's turn and the session goes idle. The app treats that turn as refused when the idle event's `stop_reason` or `stop_details` has the type `refusal`.